**Q: Work laptop, WSL 2 and git are installed, but starting a WSL session in Claude Code Desktop fails with a message saying the device is managed. How do I fix it?**

Talk to your administrator, because they control this. On devices that an organization manages, WSL sessions in Claude Code Desktop on Windows (Code tab sessions that run inside a WSL 2 distribution) may be unavailable. A session start failure with a message that the device is managed is the sign of that restriction. Having WSL 2, a distribution, and `git` in place covers the technical requirements, but availability on a managed device is still up to the organization. Administrators can read about how settings reach devices in the Desktop deployment guide.